A sales enablement specialist is drafting instructions for an assistant that screens prospects, and her document has grown into a branching chart of every qualification requirement. Carl Johnson, a sales development leader at Anthropic, summed up his team's experience on September 30, 2026 as "Give Claude a goal, not rules." The lesson came from building Anthropic's buying agent on Claude Managed Agents (beta), where explaining the agent's goal worked better than a detailed list of instructions. His example was a single sentence: "Your goal is to understand customer requirements, qualify prospects, and recommend the best plan". According to Johnson, something as simple as that was more effective than listing every qualification requirement in a flowchart. Following his approach, the specialist would state the purpose of the assistant in place of the chart.